No prompts or responses are stored by Anthropic in a Claude Platform workspace running under legacy zero data retention (Legacy ZDR). That absence of stored content explains a restriction: the feature whose job is encrypting stored data with your own key is unavailable there. That feature is CMEK, short for customer-managed encryption keys, and it attaches only to a workspace with 30-day Standard data retention or with the beta Enterprise Frontier Safeguards (EFS).